Two habits apply to all traffic from a Claude Platform application that relies on a single user profile for Enterprise Frontier Safeguards (EFS). First, route it through the workspace that has EFS turned on. Second, attach the approved profile's ID each time, on every call and not only the first one. The place for that ID is a request header named `anthropic-user-profile-id`. One profile is enough only for an application whose operator holds the key and bucket and gave a No answer about end users.